Diego's team runs Claude Code sessions on its own machines inside the company network, right next to its private GitHub server. Since the code is fetched locally, he drafts a ticket to close the firewall opening that lets Anthropic reach the server.

That opening should stay. By default, Claude Code sessions in a self-hosted environment do clone GitHub Enterprise Server (GHES) repositories from inside your network. Cloning is only part of the picture, though. Hosted pre-session flows, the repository picker among them, run on Anthropic's side before a session begins. The GHES instance therefore has to remain reachable from Anthropic infrastructure for self-hosted sessions too, and for an instance behind a firewall that means allowlisting Anthropic's outbound IP addresses. Diego withdraws the ticket. GHES support is available for Team and Enterprise plans.